**I never told the Claude API what sort of access my customer has, but the new user profile came back saying "application". Where did that come from?**

That is the default. When a request to the beta Create User Profile endpoint (`POST /v1/user_profiles`) omits the optional `access_type` field, the created profile is returned with `"access_type": "application"`. The field describes how your platform uses the API for this entity, and `application` means that the profile represents an individual end-user of your product. If the profile should instead identify a company that you resell Claude access to, send `"access_type": "passthrough"` explicitly. Setting `entity_type` to `business` doesn't switch it: Anthropic's example sends that value and still gets `application` back.